**Q: I expected the API to reject a prefill combined with extended thinking, but my request went through fine. So both features are working together?**

A: They aren't. On Claude 4.5 and earlier models, such as `claude-opus-4-5-20251101`, the Claude Messages API accepts a request that has both a prefill (your own `assistant` message placed last in `messages`) and `thinking.type` set to `enabled`. No error is raised, but the API treats thinking as off for that request. Look through the response's `content` and you'll find no `thinking` block.

A successful status therefore doesn't show that extended thinking ran. If you need thinking, drop the prefill and end `messages` with a `user` message. On models other than Claude 4.5 and earlier, any prefill returns a 400 error.